**`cleanup` in the Ruby MCP client**

`cleanup` closes the transport, the stdio connection to the MCP server, in the Ruby client of the Model Context Protocol (MCP) tutorial. It calls `@transport&.close`, where `&.` skips the call if the transport is still nil. The main script invokes it from the `ensure` clause of its `begin`...`rescue`...`ensure` block. That block's top-level `rescue` prints the error message and exits with status 1.

```ruby
def cleanup
  @transport&.close
end
```